A typo wiped out access at a boat-rental booking company. After an office move, none of the addresses that the company trusts belong to it anymore, the VPN is gone with the old office, and nobody had selected the checkbox for reaching the settings page from any IP address. All three admins are blocked from the Claude Console.

With IP allowlisting (beta), which rejects covered requests from addresses outside an organization's list, this is the case for the last resort. Ask Anthropic support at support.claude.com to turn off the allowlist.

Use this route only when no admin or owner can reach the allowlist settings page. Before that, try reconnecting from a listed network, asking another admin or owner on one, or fixing the list remotely if the checkbox is selected. In a Claude Enterprise organization, the people who count here are owners and primary owners.